The `tags` filter in the Usage and Cost Analytics API (beta header `analytics-usage-cost-2026-08-24`) combines project tag values for one key with OR and combines different keys with AND. For example, these two entries match usage whose `cost_code` is either value:

```text
tags[claude_project][cost_code][]=CC-4410
tags[claude_project][cost_code][]=CC-4411
```

One request can filter by at most 20 tag values in total. Going over that number returns a `400` error.